A robotics company is building an internal dashboard for lab bookings. Only its own engineers, all members of the company's Claude Console organization, should log in, and the developer would rather not wait for approval or maintain a tester list capped at 10 people.

Sign in with Claude, a beta service, covers this case: an OAuth app meant only for members of your Claude Console organization goes live without review. She opens the app's **Settings** tab, selects her organization under **Who can link**, and saves. The status changes to **Active**. For a publicly approved app that word means any Claude user can sign in, but here nobody outside the organization can. If the dashboard might serve outsiders someday, she should know that opening it later can stop members from signing in until Anthropic approves the app.